**Is the patient in the clinical-note-extract sample note a real person with the name stripped out?**

No. The clinical-note-extract skill, in Anthropic's GitHub repository anthropics/healthcare, ships its sample note at `plugins/healthcare/skills/clinical-note-extract/assets/sample-note.md`, and the file opens with this heading:

```
# SYNTHETIC SAMPLE — NOT A REAL PATIENT
```

The document is a pulmonary consult note in which the patient, the clinicians and the measured values are all made up. Its header lists the patient as `[SAMPLE, Synthetic]` with the record number `MRN: 000-SAMPLE`. The doctors named in it, Dr. K. Alvarez and Dr. R. Ng, belong to the same invented scenario, as do the lung function numbers.